**Honest beginner question: when is an "outcome" in Claude Managed Agents the right tool, compared with just chatting with the agent?**

Choose an outcome when you can say what "done" looks like and want the agent to get there without you reviewing each draft. An outcome, a beta feature of Claude Managed Agents, gives the session two things: the end result you expect and the way its quality is measured. The agent then works toward that target, self-evaluating and revising until the outcome is met or it runs out of iterations.

A financial model is a typical case. You ask for "Build a DCF model for Costco in .xlsx", attach a rubric of criteria the workbook must satisfy, and let the agent iterate against it.